Auth client implementations for the Model Context Protocol are shipped in the MCP SDKs. What is learned about authorization in practice is consequently meant to feed into auth defaults and ergonomics across those SDKs. This is why the MCP Authorization Interest Group counts the SDK Maintainers among its related groups and intends its findings to reach them.